Signature threshold, notice and signature form are three things to research under the law of a company's state of incorporation before a written consent is drafted. Must every director sign, or will fewer do? Are directors who did not sign owed notice, and by when? For a stockholder consent, does the same apply to non-signatory stockholders? Is wet ink, an electronic signature or a counterpart valid? Claude is directed to answer these for the state recorded in `~/.claude/plugins/config/claude-for-legal/corporate-legal/CLAUDE.md`, under Step 4 of the `/written-consent` skill in Anthropic's claude-for-legal corporate-legal plugin.